Before every push, Mei, a mobile developer, rereads her own diff line by line, hoping to catch mistakes before teammates see them. She would like a second opinion from Claude at that stage, while the changes are still only on her laptop.

The Claude Code plugin marketplace includes a code-review plugin for this purpose. It runs reviews on demand and locally, before pushing. Mei can browse the marketplace to find it.

The plugin is separate from Code Review for Claude Code, the Team and Enterprise feature that analyzes GitHub pull requests and posts inline comments on them. That feature works on a pull request and isn't available with zero data retention enabled. Because Mei wants feedback before her code leaves her machine, the code-review plugin matches her need.